**We hard-code one tool list for our cheap Claude model and a bigger one for the strong model. Static per model, so preserved thinking is fine?**

Static is not enough. The prefix check verifies that everything before a replayed thinking block, including `system` and `tools`, is unchanged. When one Claude model that runs this check reads blocks from another model that also runs it, the reader compares those blocks against its own prompt and tools. Different text means a break, just as if you had re-rendered it.

So any two models in the route where one checks the other's blocks must get identical `system` and `tools`. A model outside such a pair may keep its own prompt and tool set, provided they stay unchanged across that model's turns.